A `5xx` status on a version upload in the Claude Enterprise Plugins API leaves open the possibility that files were saved. With `503 registration_pending`, the version was definitely stored, though its registration did not complete. With any other `5xx`, it might have been stored. Working out which happened depends on knowing the plugin's `latest_version_id` from before the request, so record that value ahead of every call to `POST /v1/organizations/plugins/{plugin_id}/versions`.